**What is Arctic Frost in Anthropic's skills repository? I saw the name in a folder listing.**

Arctic Frost is one of the themes in the theme-factory skill, which lives in Anthropic's anthropics/skills repository on GitHub. Its definition is the file `skills/theme-factory/themes/arctic-frost.md`. That file describes it as "A cool and crisp winter-inspired theme that conveys clarity, precision, and professionalism." For background, a skill is a folder of instructions, scripts, and resources that Claude loads dynamically to improve performance on specialized tasks. The Arctic Frost file specifies a color palette, the typefaces for headers and body text, and the kinds of content that the theme suits best.